A pace goal for a Claude Enterprise rollout states which groups should be active by when, and what breadth (how many members use Claude) and depth (how much they rely on it) count as on track versus behind. It is checked month by month. The goal must be concrete against a signal the admin can actually read: "Every granted group returning weekly within eight weeks" is a pace, while "good adoption soon" is a wish.